**Skill and plugin security scanning (custom role capability, Claude Enterprise)**

**Skill and plugin security scanning** is a capability that can be set on custom roles in a Claude Enterprise organization. It determines which members have their own skill and plugin uploads and edits checked by Claude's security scan, which looks for signs of misuse such as sending files to a service the user didn't choose. Turn the capability on for every role that should be scanned. This per-role choice is available when the organization uses custom roles. Scanning itself doesn't apply to organizations using customer-managed encryption keys (CMEK), zero data retention (ZDR), or HIPAA configurations.